A deployment of an astronomy-club Q&A bot rejects a request as though one of its thinking settings did not exist:

```
block_binding: Extra inputs are not permitted
```

The spelling is correct. `thinking.block_binding` belongs to a beta, and the Claude API returns this 400 when the field arrives without its beta header. On a platform that offers the controls beta, the developer adds:

```
anthropic-beta: thinking-binding-controls-2026-08-01
```

Where the beta is not offered, the developer removes `block_binding` and handles `Invalid signature in thinking block` errors with strip-and-retry. That means deleting the thinking block the error names and every one after it, then resending with text and tool calls intact. All thinking blocks must go if the history holds `role: "system"` messages or two same-role messages in a row.